**Q: I reran our backfill script with identical payloads, expecting the Claude API to hand back the same user profile IDs. Is profile creation safe to repeat?**

No. `POST /v1/user_profiles` isn't idempotent, so you can't count on a repeated call to return the profile you already made. A user profile represents one end customer for request attribution, and each customer should be registered exactly once. Save the returned `uprof_` ID on your own customer record and reuse it from then on. Your backfill should skip any customer that already has a stored ID. With the Python SDK:

```python
profile = client.user_profiles.create(
    name="Harbor Logistics",
    external_user_details={"reference_id": "cust-871"},
)
# Save profile.id on the record for cust-871, and read it from there later.
```

Run this step only when the customer record holds no profile ID yet.